`allowedProviders` is a Claude Code managed setting that also decides whether Cowork (local mode) tasks in Claude Desktop can run, since Cowork runs Claude Code on the member's computer. When the list contains `anthropic`, tasks start as usual. When `anthropic` is absent from the list, no Cowork task starts. Cowork tasks read the key from `managed-settings.json` or a device management policy on the computer, unless the Claude Desktop policy sets `requireCoworkFullVmSandbox` to `true`.